**Upgrade checklist: moving the Claude Agent SDK for TypeScript from 0.3.203 to 0.3.217**

Many releases in this range added fields. The five changes below altered what existing code observes, so test each one.

- [ ] **Nested delegation.** Does any subagent start its own subagents? Version 0.3.217 lowered the depth cap from 5 to 1, which turned nested spawning off by default. Set `CLAUDE_CODE_MAX_SUBAGENT_SPAWN_DEPTH` where deeper nesting is needed.

- [ ] **Permission mode strings.** A misspelled mode sent through `set_permission_mode` used to be adopted silently. Version 0.3.214 made unrecognized modes fail with an error, so handle that error. The `'manual'` alias, which stands for the `'default'` mode, became accepted at every ingress in the same release.

- [ ] **SessionStart hooks.** Branches that match `"resume"` no longer catch forks, because 0.3.214 started reporting source `"fork"` for a session that begins as a fork.

- [ ] **Success accounting.** Version 0.3.204 introduced four values for `terminal_reason`, the field that explains why a turn ended: `api_error`, `malformed_tool_use_exhausted`, `budget_exhausted` and `structured_output_retry_exhausted`. The first two cases formerly reported `completed`, and the last two formerly omitted the field. Commands that such turns consume moved to `command_lifecycle` state `cancelled` rather than `completed`.

- [ ] **Process-exit errors.** Code that parses these errors should expect more text. Version 0.3.211 included the CLI's stderr output, so a failed child process reports its real cause and not only an exit code.